`meeting:read` and `meeting:read:admin` are two of Zoom's classic OAuth scopes, the named permissions that determine which Zoom APIs an app may call. The classic scopes reference in the Zoom plugin for Claude (`partner-built/zoom-plugin` in anthropics/knowledge-work-plugins, taken from Zoom's developer docs) describes `meeting:read` as "View your meetings" and `meeting:read:admin` as "View all user meetings". Each of the two scopes has 18 associated APIs, and the two lists contain the same entries. What separates them is whose meetings the description covers.